The Usage and Cost Analytics API is one of two families of reporting APIs that Claude offers administrators, and the Analytics APIs are the other. Token usage and cost belong to the first, for Claude Console and Claude Enterprise organizations alike. The second family reports either Claude Code use or how people use Claude in Claude Enterprise. Both names contain the word "Analytics", yet they are separate APIs with separate subjects.